An admin at a used-book marketplace picked her Google Cloud KMS key for a Claude Platform workspace, pressed **Save**, and closed the tab when a checkbox popped up. She wonders whether the change went through.

Attaching a customer-managed encryption key (CMEK) takes more than **Save**. After choosing the workspace at the top of the Claude Console's Data retention page, the full sequence is:

1. Select the key under **Encryption key** and click **Save**.
2. Tick the checkbox stating that you have read the CMEK documentation.
3. Click **Confirm**.

The message **Workspace settings updated.** then appears. After the key takes effect, Anthropic's calls to it show up in the cloud provider's audit log; on Google Cloud this requires Cloud KMS Data Access audit logs, which are off by default. The attachment is final, so the key can't later be removed from the workspace or replaced.